# Decision guide: restricting Bash in Claude Code on Windows

On Windows with Git Bash installed, Claude Code links its two shell tools. Removing the whole Bash tool, through `--disallowedTools Bash` or a bare `Bash` or `Bash(*)` deny rule in a settings file, switches off the PowerShell tool as well. The session then starts with no shell tool. Choose a configuration by what you want Claude to be able to run.

**PowerShell, but no Bash.** Keep the deny rule and set `CLAUDE_CODE_USE_POWERSHELL_TOOL` to `1`, either in your environment or in the `env` block of a settings file. The PowerShell tool then stays on next to the Bash deny rule.

**Bash, minus a few commands.** Swap the bare `Bash` entry for scoped deny rules, which name particular commands, in the same settings file or flag. An example is `Bash(git push *)`. Claude keeps the Bash tool.

**Bash with scoped denials, plus PowerShell.** Scoped rules alone leave the PowerShell tool off. Also set the variable to `1`, or add a scoped `PowerShell` permission rule.

**How you'd notice the no-shell state.** Claude Code emits this message at startup:

```text
Denying Bash also turns off the PowerShell tool, so Claude has neither. To use PowerShell, set CLAUDE_CODE_USE_POWERSHELL_TOOL=1.
```

Non-interactive mode with text output prints it on stderr, while an interactive session writes it only to the debug log. Older versions differ. Before v2.1.305, interactive sessions also printed it on stderr at startup. Before v2.1.287, the PowerShell tool was turned off the same way with no warning.